**Advisor and model-free check: two things outside the extra-pass rule (Claude Managed Agents, beta)**

An advisor and a model-free check are both compatible with an agent that answers one question at a time, even though extra passes that re-check, vote on or regenerate answers are discouraged. The advisor is consulted by the agent mid-turn and is a separate choice. The model-free check runs in application code and calls no model, for example by confirming that each cited quote appears word for word in the source. An answer that fails it may be sent back to the same session, a few times at most.